Reading a child organization's plugin marketplaces, rather than those of the organization where the key was made, is possible with a `read:org_audit` or `read:compliance_org_data` key created for all of a parent organization's linked organizations. The child is identified by UUID or by its ID with the `org_` prefix; a value in neither form produces a 400. If the organization is not a child of the key's parent, or lacks the Plugins API, the response is a 404. In the Anthropic Terraform provider, this value goes in the `organization_id` argument of the `anthropic_beta_plugin_marketplaces` data source.